The answer box on a surf school's website is printing a dump of object data where a sentence about tomorrow's conditions should be. The TypeScript code gets Claude's final message and logs the whole thing.

A final message from the SDK tool runner (beta on Claude Platform), which runs Claude's tool calls until the answer is ready, isn't a string. It holds a list of content blocks, and the code selects the text ones:

```typescript
const finalMessage = await runner;
for (const block of finalMessage.content) {
  if (block.type === "text") {
    console.log(block.text);
  }
}
```

Other SDKs make the same check in their own syntax. Python tests `block.type == "text"`, PHP tests `$block->type === 'text'`, and C# calls `block.TryPickText(out var textBlock)` and then reads `textBlock.Text`.